**Questions developers ask before building legal summarization on Claude**

*Is there an implementation I can study first?*
Yes. The Claude Cookbook includes a summarization recipe with an example of legal summarization built on Claude, at https://platform.claude.com/cookbook/capabilities-summarization-guide.

*Can I just send a contract and ask Claude to summarize it?*
You will get better results with more direction. No document has one correct summary, and when the instructions are vague, Claude can have difficulty working out which details belong in the result. Decide on the specific information the summary must contain before you build.

*Our attorneys want every summary in the same layout. Is that possible?*
Claude can produce structured summaries that follow a format you set in advance. Standardized summaries read more easily and let legal professionals grasp the key points quickly. They also make one document simpler to compare with another, and they help readers understand material that is heavy with complex legal language or technical jargon.

*How will a lawyer check what the summary says?*
Prompt Claude to include accurate citations for every legal point that it references. Citations let legal professionals review the summary and verify its content. Proper attribution and citation are crucial in legal summaries, both for credibility and for compliance with legal standards.

*What score tells me the summaries are good?*
There is often no such number. Summary evaluation is notoriously challenging because, unlike many other natural language processing tasks, it frequently has no clear-cut, objective metric. It can also be highly subjective, since different readers care about different aspects of a summary. For that reason, set your success criteria before you begin building.